A team is moving its spreadsheet-cleanup agent from the Messages API to Claude Managed Agents. In the old version, the stronger model that offered planning help was set up with `max_uses`, `max_tokens` and caching options. The developer can't find where those go in the new configuration.

They have no place there. The advisor, a beta feature in which the working model consults a higher-intelligence model for guidance, is configured differently in the two products. The Messages API advisor tool, type `advisor_20260301`, takes all three options. The `advisor` setting in a Managed Agents `multiagent` block takes no `max_uses`, `max_tokens` or `caching` options, so the developer drops them and writes this inside the block:

```json
"advisor": {"type": "enabled", "model": "claude-opus-5-5"}
```

If the team depends on those three controls, the Messages API tool is the version that offers them.